Adding `output_config={"effort": "high"}` to a Python Messages API call for Claude Fable 5.2 changes nothing, since naming a model's default behaves exactly like omitting the value. The same argument does raise token spending on Claude Haiku 5.5, Claude Sonnet 5.6, Claude Opus 5.5 or Claude Opus 5.6, because those four start from `medium`. Every other supported model starts from `high`. What decides the outcome is the model's default level for the effort parameter.